# A clever one-liner in a hook

Yuki, a technical writer, added a hook to her plugin that tidies Markdown. To keep things compact, she wrote the whole program inline with `python3 -c`, and a second hook picks its script with a wildcard under `$HOME`. When she validated the plugin in the developer portal for the Claude plugin directory, the report blocked it with **Command path can’t be followed**.

In the command of a hook or an MCP server, each path has to be written in full from `${CLAUDE_PLUGIN_ROOT}`, the variable Claude Code sets to the plugin's installation directory. Another variable, a command substitution, a wildcard or an inline program blocks submission. Yuki moves each program into its own file inside the plugin folder and spells out the complete path:

```bash
python3 ${CLAUDE_PLUGIN_ROOT}/scripts/tidy.py
```